Ingrid has written the logic for a Rust program that checks ferry timetables. She wants Claude for Desktop to start the program and exchange messages with it through its input and output streams, and she would rather not run a web server for it.

The fit is a STDIO-based Model Context Protocol (MCP) server. A transport is the channel that carries protocol messages, and `rmcp`, the MCP SDK for Rust, provides `stdio` as its standard input and output transport:

```rust
use rmcp::transport::stdio;
```

The MCP weather tutorial enables it with this dependency line:

```toml
rmcp = { version = "3.4", features = ["server", "macros", "transport-io"] }
```

Choosing `stdio` brings one strict rule. Standard output carries the JSON-RPC messages, so Ingrid must never call `println!()` or `print!()`, which would corrupt them and break the server. Her diagnostics go to stderr through `eprintln!`, or to a logger writing to stderr or files.